**Streaming on the Claude API**

Streaming sends a reply while it is being generated. The Claude API delivers a series of events, each carrying the next piece of text or tool input, and the application shows each piece on arrival. The user starts reading at the first token instead of waiting for the whole reply. Total time can stay the same while the perceived wait gets shorter. An application should stream whenever a user watches the reply arrive.